**Q: Formal wording for "they bought the company", "big deal" and "good fit" under ib-check-deck?**

All three phrases appear in the IB Terminology Reference, the investment banking (IB) wording guide of the ib-check-deck skill, which is part of the pitch-agent plugin in Anthropic's GitHub repository anthropics/financial-services. "They bought the company" is rewritten in the passive voice as "the company was acquired". "Big deal" is replaced by "transformative transaction". "Good fit" has two listed alternatives, "strategic fit" and "compelling strategic rationale". The first two phrases each have a single listed replacement.